**Five habits to replace when writing Java against the Claude API**

Each entry pairs a common habit with the better practice in the Anthropic Java SDK.

**Habit: typing the API key into the source for local work.**
Call `AnthropicOkHttpClient.fromEnv()`, the preferred form for local development. The builder call `.apiKey("your-api-key")` belongs only where a particular key has to be injected.

**Habit: giving up environment credentials because a header is needed.**
No trade is required, since the builder has its own `fromEnv()`. A key that is not scoped to one workspace combines the two:

```java
AnthropicClient client = AnthropicOkHttpClient.builder()
    .fromEnv()
    .putHeader("anthropic-workspace-id", "wrkspc_...")
    .build();
```

**Habit: waiting for a `Model.*` constant before trying a new model.**
Those typed constants trail model launches. Pass the id as text on `MessageCreateParams.builder()`, for example `.model("claude-opus-5-6")` for Claude Opus 5.6. The string form works for any model id.

**Habit: swapping `anthropic-java` out for a cloud platform artifact.**
An artifact such as `anthropic-java-foundry` joins the build next to `anthropic-java`. Keep both dependencies, and give them one shared version number.

**Habit: writing a reflection program to list a class's members before coding.**
Its first build is slow enough that many environments push it into the background, and the result is a loop of checking whether it has finished. Write the real code with the names you have located and compile it. The compiler reports `cannot find symbol` for any member that is wrong, so the extra program is unnecessary.